**Q: How do tool result clearing and async tools interact on the Claude Messages API? I care mostly about cache hit rate.**

Context editing is supported, but `clear_tool_uses_20250919` never removes async calls or any of their results, even after a call has ended.

That has a cache cost. The retained results can hold the prompt above an `input_tokens` trigger, which is the default trigger. While it stays above, each new ordinary (non-async) result can cause an older one to be cleared, and every such clearing invalidates the prompt cache.

Set `clear_at_least` so that clearing happens in larger batches. You then avoid a pattern where one small clearing, and one cache invalidation, follows each new result.